A firm preparing UK taxes might need an estimate of Corporation Tax for an accounting period, a check on P11D requirements, or a view of which assets qualify for Annual Investment Allowance. It might also want a VAT return summarised and broken down by tax code. Claude can provide all four through the Dext connector, whose marketplace listing groups them under UK tax prep.